The per-message effort message (Claude API beta `mid-conversation-output-config-2026-07-01`) has looser placement than other mid-conversation system messages.

```json
{"role": "system", "content": [], "output_config": {"effort": ...}}
```

Standing alone, it is accepted at any position in `messages`, though it should be added after everything already sent and then left there. Next to a system message with content, both must obey the usual rules: follow a user message (or an assistant message ending in server-tool use), be last or be followed by an assistant turn, and never be `messages[0]`.